A support-desk assistant stores each conversation and resends it every turn. One day a customer pastes a database password into the chat, and the developer writes a cleanup job that blanks it from the stored history. On Claude models with preserved thinking, such as Claude Opus 5.5, that edit is only half the work. Preserved thinking is the feature that decides which earlier thinking blocks (Claude's reasoning, sent back with the history) the model can use, and each block is tied to everything that came before it.

When you strip secrets, personal data, or injected text from the history, also delete every thinking block that follows the first place the material appeared. Claude carries on without that reasoning.

A related rule covers incoming material: a file that your user wouldn't expect Claude to trust belongs only in a `tool_result` block.